**Q: Two runbooks at work disagree. One writes `--beta feature1,feature2` for the Claude Platform CLI, the other writes `--beta feature1 --beta feature2`. Which one do I fix?**

Leave both alone, since each is valid. The Claude Platform CLI takes the names of beta features through its `--beta` flag, and it offers two ways to enable several of them. You can pass one flag whose value lists the names separated by commas:

```
--beta feature1,feature2
```

Or you can repeat the flag, once per name:

```
--beta feature1 --beta feature2
```

The placeholders `feature1` and `feature2` stand for real beta names, which must match what each feature's documentation states. Choosing one style for both runbooks is only a matter of consistency.